**Is the one-hour cache in Claude Code a free upgrade?**

*I wander off for coffee a lot mid-session. A longer cache sounds strictly better, so shouldn't I just set everything to an hour?*

It comes with a trade-off. Picking `"1h"` does keep Claude Code's prompt cache warm through longer breaks, which suits your habit. However, the API bills every cache write at a higher rate under the one-hour lifetime than under the five-minute lifetime, `"5m"`.

That applies to both keys that set a lifetime: `promptCacheTtl` for the main conversation, and `subagentPromptCacheTtl` for subagents, workflows and background requests. Each key requires Claude Code v2.1.242 or later. Neither is set by default, and while a key is unset, each request it would cover simply gets its default lifetime.